**Live translation in Claude is iPhone-only and limited to Max subscribers, right?**

No, it is broader than that on both counts. According to Anthropic's December 17, 2026 changelog entry, Claude's live translation, which lets Claude translate out loud between you and someone who speaks another language, is in beta on both iPhone and Android. It is available on three plans: Pro, Max, and Ultra. Language coverage matches Claude's voice mode, so live translation works in all 50 voice mode languages. A Pro subscriber with an Android phone can therefore use the beta, just as a Max or Ultra subscriber with an iPhone can.